An event planner opens a conversation with Claude in Cowork, types one short request, and gets a reply that reflects details she never typed in that conversation. She scrolls up and finds only her own sentence.

The explanation is prepended context: material added to the conversation before Claude sees the user's first token. A lot of it gets added, so she is not the only author filling the context window, the limited space that holds what Claude is working from. That material takes up room, and it can shape what Claude says.

The exact contents differ from one Claude product to another, so what precedes her message in Cowork may not match what another product adds. When a reply surprises her, she can go through it part by part and guess which prepended material influenced each one.